**`pathToClaudeCodeExecutable` (TypeScript Agent SDK)**

`pathToClaudeCodeExecutable` is a string option of `query()` in the TypeScript Agent SDK that gives the path to the Claude Code executable. By default the path is auto-resolved from the native binary bundled with the SDK as an optional dependency. In an ordinary install, set it only if optional dependencies were skipped or the platform isn't in the supported set. Executables compiled with `bun build --compile` also use it, passing the path that `extractFromBunfs()` returns.

```typescript
const options = { pathToClaudeCodeExecutable: "/path/to/claude" };
```